`-listen localhost:0` is the flag that developers append to `cma-server-admin login` when their self-hosted Claude Managed Agents server uses Microsoft Entra ID as its identity provider:

```bash
./cma-server-admin login -listen localhost:0 https://cma.example.com
```

It goes with a change on the administrator's side. The application registered in Entra ID for terminal login uses the redirect URI `http://localhost/callback` in place of the usual `http://127.0.0.1/callback`.